**Which data stays local when Claude Code cloud sessions run on your hosts**

Two kinds of data can stay on infrastructure your organization controls during a Claude Code cloud session: the checked-out repository and the artifacts a build produces. Session content does not stay there, because it is sent to `api.anthropic.com` regardless. This split describes Claude Code self-hosted environments, which Team and Enterprise organizations can enable in public beta. Organizations with Zero Data Retention or the HIPAA configuration can't use them.